Tomás narrates audiobooks for a living and subscribes to Claude Pro. He would like to speak his scheduling questions and script notes into the Claude app on his phone between recording sessions, but he has kept typing them because he wants to know first whether his voice would be used to train a model.

Dictation on the Claude mobile apps, the feature that converts a spoken prompt to text, fits what he wants to do. On consumer products such as Claude Free, Pro and Max, Anthropic does not use a person's voice from dictation for training its models. One distinction matters for Tomás: this covers his voice, not necessarily his words. If he has allowed Anthropic to use his chats or coding sessions to improve Claude, the transcribed text may be used in accordance with his privacy settings.